A candidate without a completed trace counts for nothing in the totals and goes on a separate list as unproven. Working across an entire codebase does not relax that standard: each claimed candidate must have its path recorded, starting from a named entry point, even while every code path is being tracked. Claude is given this rule in Default Attack Surface Reduction, the first stage of the attack-surface-analysis skill in Anthropic's Claude Security plugin for Claude Code.